**Building a full request address for Zoom Docs**

To assemble a complete URL for a call that works with Zoom Docs files, two parts are joined: a fixed base and an endpoint path. The path always opens with `/docs/`, and the base placed in front of it is `https://api.zoom.us/v2`. Fetching a file's metadata, for example, uses this address:

```
GET https://api.zoom.us/v2/docs/files/{fileId}
```

This base and this path prefix hold across the Zoom Docs API as it is inventoried in `zoom-docs.md`, a reference file of the Zoom plugin in Anthropic's knowledge-work-plugins repository.